**If a customer opens a second browser tab during a Zoom Cobrowse session, the session just carries on automatically, right?**

Not automatically. The multi-tab persistence example in the cobrowse-sdk skill of the Zoom plugin, a partner-built Claude plugin in Anthropic's knowledge-work-plugins GitHub repository, says that Cobrowse sessions can continue across tabs, but it attaches two conditions. The session has to be configured correctly, and the browser's constraints have to be met. Multi-tab persistence, meaning a session that keeps going across more than one tab, depends on both, so a Zoom Cobrowse integration shouldn't assume it will always happen. The example doesn't list the settings or the browser constraints itself. It points readers to the official Features page and to the Get Started page.